**What a variant manifest holds, and what it leaves to the trade study**

The claude-for-manufacturing plugin, published in the GitHub repository anthropics/claude-plugins-official, defines handoff contracts: files that fix the shape of data one skill emits and another consumes. One of them is the variant manifest contract, at contract version 4. The `design-space-explore` skill emits the manifest, and the `trade-study-report` skill consumes it.

A manifest records design variants and their measured properties. Each row identifies one variant, gives its parameter values and status, and carries model-computed properties such as mass and volume. Its scope ends there. Criteria, weights and scores are not in it. They belong to the trade study matrix, a separate input that `trade-study-report` loads on its own.

Two further items also come in separately, along with that matrix. The first is criterion direction, stated once for each criterion. The second is constraint compliance, which concerns whether an option meets its hard requirements. The manifest carries neither of them.

Direction has to be given criterion by criterion because the criteria in an engineering trade study do not all point the same way. Mass and cost are lower-is-better, while other criteria are higher-is-better. A manifest row can state that a variant has a mass of 0.351 kg, but the row does not say whether a smaller figure should count in the variant's favor. That judgment arrives with the direction. The contract warns about the consequence of a mistake here in one sentence: "Getting this wrong silently inverts the result."

The division of work is therefore that the manifest describes the variants and what was measured on them, and `trade-study-report` adds the basis on which they are compared.